**Glossary of terms in Compliance API Security posture results**

These terms describe the JSON that `GET /v1/compliance/organizations/{organization_id}/security_posture` returns.

**Top-level fields.** There are five. `type` is always `security_posture`, `organization_id` is the organization's UUID, `evaluated_at` is the RFC 3339 UTC time at which every control was evaluated, `comments_status` says whether attestation comments were read, and `controls` holds the entries. Fields are never omitted; an empty one is `null`.

**`id`.** A control's permanent identifier, shared by all organizations, such as `directory_sync_enabled`. Use it as a key.

**`display_name`.** An English label such as "Directory sync (SCIM)". Its wording may be revised.

**`section`.** The group a control belongs to. Today's 10 values are `identity_access`, `data_privacy`, `capabilities`, `connectors_integrations`, `chats_desktop_mdm`, `cowork_admin_console`, `cowork_desktop_mdm`, `claude_code_admin_console`, `claude_code_managed_settings`, and `healthy_adoption`. More can be added, and an unfamiliar value should be handled as its own section.

**`rating`.** The control's result, which follows from `status`.

**`status`.** The reason behind the result. In Anthropic's example response, `sso_enabled` is `passed` on both fields. `directory_sync_enabled` is also rated `passed`, although it is "Off" where "On" is desired: its status is `failed_check_accepted_risk`, and its attestation has `state` `in_force`. Reading `status` separates the two cases, which `rating` cannot do.

**`attestation`.** The control's Security posture attestation, or `null`. An object here may describe an attestation that is not in effect. A `null` is no proof that nobody attested, since the field is `null` while `status` is `descriptive`, `not_applicable`, or `not_evaluated`, and in certain other cases.